A Claude Enterprise team may want sessions from Claude Tag, Claude in Chrome, Cowork, Claude Code, Claude Science, Claude for Microsoft 365, the new projects experience, or the Claude add-ins for Google Docs, Google Sheets, and Google Slides. The same team may need claude.ai chats, files, and projects, the settings actually in force in each organization, or the users, roles, and groups of all linked organizations. Each of these is available through the Compliance API, which provides them to Claude Enterprise organizations in addition to activity events.